The Rate Limits API is a part of Claude Platform that Anthropic released on April 24, 2026. It is meant for administrators, and it lets them programmatically query configured rate limits. The query covers two scopes: the rate limits configured for the administrator's organization and those configured for its workspaces.